A lab technician setting up Anthropic's computer-use-best-practices demo, part of the claude-quickstarts repository, cannot remember whether he saved his secret key in the project's settings file. He would like a yes or no answer without the key itself appearing in the terminal.

The demo's `first-run` skill, which instructs Claude on guiding a first run, uses one line for this check:

```bash
[ -f .env ] && grep -q '^ANTHROPIC_API_KEY=.' .env && echo 'API key: set' || echo 'API key: missing'
```

The command confirms that `.env` exists and that `ANTHROPIC_API_KEY` has a value. It prints only `API key: set` or `API key: missing`. The `-q` flag matters here, because the skill bars Claude from running `grep` on `.env` without it: the key must never appear in the conversation or in Claude's context.